A developer building a bread-baking coach admires how Claude Fable 5.2 (`claude-fable-5-2`) converses on claude.ai and wants to see the standing instructions behind it. His method so far has been to coax the chat into reciting them and paste the fragments into a notes file.

Those standing instructions are a system prompt, and Anthropic publishes it. The system prompt that Claude Fable 5.2 uses on claude.ai and in the Claude apps appears in the release notes of the Claude Platform documentation, at `https://platform.claude.com/docs/en/release-notes/system-prompts/claude-fable-5-2`.

Reading the published text gives him Anthropic's own copy in place of his fragments. Its stated scope is claude.ai and the Claude apps. For writing the baking coach's own instructions, he can also turn to Prompting Claude Fable 5.2, Anthropic's guide to the behavioral differences and prompting patterns specific to that model.